**Could someone paste a working curl command for fetching one of our org's connectors?**

This calls the Claude API's Get Connector endpoint:

```bash
curl https://api.anthropic.com/v1/organizations/connectors/$CONNECTOR_ID \
    -H 'anthropic-version: 2026-10-21' \
    -H 'anthropic-beta: ce-connectors-2026-09-16' \
    -H "Authorization: Bearer $ANTHROPIC_API_KEY"
```

Set `CONNECTOR_ID` to the Connector's `mcpsrv_`-prefixed ID. The key must be an Admin API key with `read:connectors` or `read:org_audit`, or a Compliance Access Key with `read:compliance_org_data`, a scope accepted only while the Compliance API is enabled. Keep the `anthropic-beta` line, because leaving it out returns `404`. The Connectors API is in beta for Claude Enterprise organizations only, and it is not available to Claude Platform (Claude Console) organizations or organizations with HIPAA readiness enabled.